A catering company's event assistant dies with a stack trace whenever the calendar backend turns down a booking, and the customer's conversation is lost with it. The agent is a hand-written Python loop around `client.messages.create`.

On the Claude API, a failed tool call has its own signal: `is_error: true` on the `tool_result` block, the block that carries a tool's outcome back to Claude. When a tool raises, whether over a malformed date or an event the calendar API rejects, the loop should send the error message back with that flag and keep running.

```python
except Exception as exc:
    tool_results.append(
        {
            "type": "tool_result",
            "tool_use_id": block.id,
            "content": str(exc),
            "is_error": True,
        }
    )
```

Here `block` is the `tool_use` block in which Claude asked for the tool. The model, `claude-opus-5-6` in Anthropic's example, then receives both the flag and the error text.